**Q: I assumed message threads make every Claude API request start faster. Wrong?**

That's too broad. A message thread lets calls after a conversation's first send only their new messages, so the gain appears as lower time to first token (TTFT), as the client sees it, on those later calls only.

Three cases get no improvement: a task that consists of a single call, a wait that is measured on a task's first call, and code that rebuilds the history between calls. Short prompts are a different problem. There is little upload to leave out, so expect a measurement to come back as "can't tell". A long, append-only conversation with many calls is where the effect has room to show.